Remote control is the recommended way to connect a server or cluster to Claude Science (beta) in Claude. Setting it up takes one command, run on the machine you want to connect. Code then runs in a sandbox by default, which limits the files and sites the code can reach and so helps keep the machine and its data safe. On Team and Enterprise, an admin needs to turn remote control on, and it isn't available to every organization yet. HIPAA organizations can't use it and have their own steps for SSH.